The `id` of a Claude API user profile is the opaque `uprof_` value returned by `POST /v1/user_profiles`, and it identifies one end customer on the requests you send for them. It belongs on your customer record. Every instance of your service should read it from that record instead of creating a user profile of its own. The create endpoint isn't idempotent, so each call makes a new profile.